**I'm using the tool runner in Anthropic's TypeScript SDK and want to spot failed tool calls before they go back to Claude. Is there a hook?**

Yes: `runner.generateToolResponse()`. While iterating the beta tool runner, await it on turns where `message.stop_reason` equals `"tool_use"`. Confirm that a result came back and that its `content` isn't a string, then look for `tool_result` blocks flagged `is_error`. Throw to end the loop, or log and continue so Claude deals with the failure. `myTool` is a tool you've defined.

```typescript
const runner = client.beta.messages.toolRunner({
  model: "claude-opus-5-6",
  max_tokens: 1024,
  tools: [myTool],
  messages: [{ role: "user", content: "Run my_tool with the query 'hello'." }]
});

for await (const message of runner) {
  const result =
    message.stop_reason === "tool_use" ? await runner.generateToolResponse() : null;
  if (result && typeof result.content !== "string") {
    for (const block of result.content) {
      if (block.type === "tool_result" && block.is_error) {
        throw new Error(`Tool failed: ${JSON.stringify(block.content)}`);
      }
    }
  }
}
```